**`ANTHROPIC_API_KEY` and `VOYAGE_API_KEY` in the Claude Cookbook RAG guide**

`ANTHROPIC_API_KEY` and `VOYAGE_API_KEY` are the two environment variables that hold credentials in the Claude Cookbook guide "Retrieval augmented generation" (RAG), published July 2, 2024. The first stores the Anthropic key and the second stores the Voyage AI key. The guide's Python setup assigns both through `os.environ`:

```python
import os
os.environ["VOYAGE_API_KEY"] = "VOYAGE KEY HERE"
os.environ["ANTHROPIC_API_KEY"] = "ANTHROPIC KEY HERE"
```

Both quoted values are placeholders. Replace "VOYAGE KEY HERE" and "ANTHROPIC KEY HERE" with real keys before running the rest of the code.